`--no-chrome` is a Claude Code CLI flag that starts a single session without the Chrome integration. It is meant for people who have turned on the **Enabled by default** setting, which connects Claude Code to the browser automatically. The flag skips the browser for that one session only and leaves the setting on. Run it in your terminal:

```bash
claude --no-chrome
```